**How do I change just one setting on a workload identity federation rule through the Claude API?**

Call the Update Federation Rule endpoint, `POST /v1/organizations/federation_rules/{federation_rule_id}`. It performs a partial update, so the JSON body carries only the settings you want to change. The path parameter `federation_rule_id` is the ID of the rule you are editing, and the call returns the `FederationRule` object. Authenticate with an OAuth access token that has the `org:admin` scope; Admin API keys are refused.

```bash
curl https://api.anthropic.com/v1/organizations/federation_rules/$FEDERATION_RULE_ID \
    -H 'Content-Type: application/json' \
    -H 'anthropic-version: 2026-10-21' \
    -H "Authorization: Bearer $OAUTH_ACCESS_TOKEN" \
    -d '{"token_lifetime_seconds": 3600}'
```

Here `$OAUTH_ACCESS_TOKEN` holds that token. Note that the verb is POST, and that `match` and `target`, if you send them, overwrite the stored objects completely.